Your Anthropic account team is the sole route to MCP tunnels in Claude Enterprise, the feature that brings private Model Context Protocol (MCP) servers into claude.ai. Send the team a request that includes the organization ID shown under **Organization settings > Organization and access**. The organization must be on the Enterprise plan, and certain compliance configurations make tunnels unavailable. Anthropic switches the feature on one organization at a time.